**Briefing: AI Companion on Windows, macOS and Web in the Zoom Meeting SDK**

This briefing covers the three non-mobile targets described in the AI Companion reference of the partner-built Zoom plugin for Claude, in Anthropic's knowledge-work-plugins repository.

**Windows.** The C++ example includes `zoom_sdk.h`, obtains an `IMeetingService*` and asks it for an `IMeetingAICompanionController*`. Method names begin with capitals. `GetAvailableFeatures()` returns an `IList<AICompanionFeature>*`, which is walked by index using `GetCount()` and `GetItem(i)`.

```cpp
#include "zoom_sdk.h"

IMeetingService* meetingService = SDKInterfaceWrap::GetInst().GetMeetingService();
IMeetingAICompanionController* aiController = meetingService->GetMeetingAICompanionController();

bool isEnabled = aiController->IsAICompanionEnabled();

IList<AICompanionFeature>* features = aiController->GetAvailableFeatures();
for (int i = 0; i < features->GetCount(); i++) {
    AICompanionFeature feature = features->GetItem(i);
}
```

**macOS.** The Objective-C example starts from the shared SDK object and ends with a `ZoomSDKMeetingAICompanionController`. Its status check yields a `BOOL`, and the available features come back as an `NSArray` whose elements are `NSNumber` values.

```objc
#import <ZoomSDK/ZoomSDK.h>

ZoomSDKMeetingService *meetingService = [[ZoomSDK sharedSDK] getMeetingService];
ZoomSDKMeetingAICompanionController *aiController = [meetingService getAICompanionController];

BOOL isEnabled = [aiController isAICompanionEnabled];
NSArray *features = [aiController getAvailableFeatures];
for (NSNumber *feature in features) {
    NSLog(@"Feature: %@", feature);
}
```

**Web.** A team that ships both desktop and browser clients cannot carry the controller pattern over, because the Zoom Web SDK does not expose direct AI Companion controls. Three things determine AI Companion behavior in a web meeting: the account's settings, the meeting's settings and the host's controls. The Web SDK honors these settings without extra code. To look for AI-related settings, a web app reads the meeting info through a callback:

```javascript
ZoomMtg.getCurrentMeetingInfo(function(result) {
  console.log('Meeting info:', result);
});
```